**The project page in Claude Desktop on 3P**

A project's page in Claude Desktop on third-party (3P) lists the project's tasks and chats, and has the **Instructions**, **Memory**, **Scheduled**, and **Folder** rows. Version 20.3155.0 or later adds a **Files** row for adding files to the project. Before version 19.9903.0, the page has **Context** and **Memory** headings in place of the rows. Folders are listed under **Context**, and the **+** next to it does what **Add** next to **Folder** does.